No error came back, yet a dependency-upgrade bot finished its session without touching a single file of the project it was given. The team runs it in their own sandbox image against a self-hosted Claude Managed Agents server.

A worker that starts without `cma-with-repositories` behaves this way: the session runs with no repository, and the client gets no error. That script clones one session's repositories, and it has to run before the worker starts. It ships in the release archive as `image-build/with-repositories.sh` and must be installed under its new name and made executable:

```dockerfile
COPY image-build/with-repositories.sh /usr/local/bin/cma-with-repositories
RUN chmod +x /usr/local/bin/cma-with-repositories
```

The team then places it in front of the worker's command, as in `cma-with-egress cma-with-repositories ant beta:worker run ...`. Images that run the archive's `kubernetes/sandbox/worker.sh` skip the prefix, since that script already starts the worker this way.